`global.anthropic.claude-haiku-4-5-20251001-v1:0` is the model ID that selects Claude Haiku 4.5 on Amazon Bedrock's `bedrock-runtime` endpoint, home of the InvokeModel and Converse APIs. It is a Bedrock-style ID, and on that endpoint it takes the place of the ID used on the Claude API, `claude-haiku-4-5-20251001`. The Bedrock-style form wraps the Claude API string in a `global.anthropic.` prefix and a `-v1:0` suffix.

```
global.anthropic.claude-haiku-4-5-20251001-v1:0
```